**Why order quantities can arrive negative**

Negative quantities on sales order and item fulfilment lines can be a convention and not an error: they stand for stock leaving. The join-keys reference of the data-consolidate skill in Claude for Manufacturing attributes this convention to NetSuite. It says Infor M3 does the opposite and records those line quantities as positive. The flag that detects the all-negative pattern is `sign_convention`, and because of its positive convention, Infor M3 data never triggers it.